# Briefing: Host Methods and Participant Controls on Stream in the Zoom Video SDK for Web

**Where the methods are.** In the Zoom Video SDK for Web, media operations belong to the `Stream` object. The API reference in the partner-built Zoom plugin (anthropics/knowledge-work-plugins) puts it at Level 2, beneath the `VideoClient`, and gives it video, audio, virtual background, screen share and processor methods. `VideoClient.getMediaStream()` returns it and has to be called after joining.

**Marked for the host.** The reference labels three Stream methods as host methods. `muteAllAudio()` mutes everyone, `unmuteAllAudio()` unmutes everyone, and `lockShare(isLocked)` locks screen sharing.

**Other audio controls.** `startAudio(options?)` and `stopAudio()` start and stop audio. `muteAudio(userId?)` and `unmuteAudio(userId?)` accept an optional user ID, as does `isAudioMuted(userId?)`, whose result is a boolean.

**Sharing state.** `setSharePrivilege(privilege)` sets the share privilege. The sharer's numeric user ID comes from `getActiveShareUserId()`, and `getShareUserList()` returns the sharers as `Participant[]`. `getShareStatus()` returns a value of this enum:

```typescript
enum ShareStatus {
  Sharing = 'Sharing',
  Paused = 'Paused',
  End = 'End'
}
```

**Video presentation.** `spotlightVideo(userId)` spotlights a user and `mirrorVideo(enable)` mirrors video. `screenshotVideo(userId?)` captures a video screenshot and returns `Promise<Blob>`.

**Combining them.** The `VideoClient` method `isHost()` returns whether the current user is host, so it can guard the host methods:

```typescript
// client has already joined the session
const stream = client.getMediaStream();
if (client.isHost()) {
  stream.muteAllAudio();
  stream.lockShare(true);
}
```